"Nothing inside, safe to ignore" is how a public library system's plugin inventory labels any version whose list of parts has zero entries. One such version changes settings in staff members' apps.

The inventory reads the wrong field. In the Plugins API for Claude Enterprise, `components` omits four kinds of declaration: monitors, LSP servers, workflows, and app settings. The `reach` field counts everything that the version declares, those four included. A version with an empty `components` list can therefore be `privileged`, like this settings-only one, and it can even be `remote` if something else it declares makes it so. The label should come from `reach`, with `contained` as the lowest tier and `null` handled as unclassified.